**I already have a memory's text on my side. Do I really need another API call just to get its hash for a conditional update?**

No. The memory store server in the beta Claude API applies no content normalization, so you can compute `content_sha256` yourself. Encode the content as UTF-8, take the SHA-256 of those bytes, and write the result as 64 lowercase hexadecimal characters.

Put that value in the `content_sha256` field of a `precondition` whose `type` is `"content_sha256"` when you call the Update a Memory endpoint. Hash the content that you expect to be stored now, not the replacement text. If the stored memory's hash differs from yours, the request fails with HTTP status 409.